Noor, a new systems administrator at a publishing house, wants to call the API from her terminal before automating edits to the access sets that Claude uses in Slack. She needs the exact URL and headers.

Those sets are Claude Tag Bundles, edited with the Update Bundle endpoint of the Claude API's beta Claude Tag organization API. In curl:

```bash
curl https://api.anthropic.com/v1/organizations/claude_tag/bundles/$BUNDLE_ID \
    -H 'Content-Type: application/json' \
    -H 'anthropic-version: 2026-10-21' \
    -H 'anthropic-beta: experimental-claude-tag-2026-10-21' \
    -H "Authorization: Bearer $ANTHROPIC_API_KEY" \
    -d '{}'
```

`$BUNDLE_ID` holds the Bundle's identifier, which starts with `capp_`, and the API key travels as a bearer token in the `Authorization` header. The `anthropic-beta` header carries `experimental-claude-tag-2026-10-21`. The body here is empty, and since fields left out stay unchanged, Noor replaces `{}` with `display_name`, `description` or `instructions` when she wants to make an edit.